`anthropic-ai/sdk` is the Composer package name of the Anthropic PHP SDK, which provides the `Anthropic\Client` class and the Claude Managed Agents methods under `$client->beta`. The installation command for Managed Agents work adds it together with Guzzle, whose package name is `guzzlehttp/guzzle`. Both names go into one `composer require` command:

```bash
composer require "anthropic-ai/sdk" "guzzlehttp/guzzle"
```